**Porting our vault code from Python to Java and C#: what is the "which part of the request" option called there?**

In Claude Managed Agents (beta), an `environment_variable` vault credential is a secret that the sandbox holds as an opaque placeholder and that is replaced with the real value when a request leaves. The option you mean is `injection_location`. Java and PHP spell it `injectionLocation`, while C# and Go spell it `InjectionLocation`.

It is an optional object inside `auth`, at the same level as `networking` (`Networking` in C# and Go), so don't nest it under the networking settings. It has two boolean fields: `header` allows the secret in request headers, and `body` allows it in the request body. C# and Go capitalize them as `Header` and `Body`.

```json
"injection_location": {"header": true, "body": false}
```